**Lab exercise: six filters, three guaranteed empty answers**

*Goal.* Learn how the `group_type` query parameter behaves in Claude Platform's Rate Limits API, using the Python SDK. The endpoints belong to the Admin API, so put an Admin API key in `ANTHROPIC_API_KEY`.

*Step 1.* Print only the organization's batch limits:

```python
client = anthropic.Anthropic()

rate_limits = client.organization.rate_limits.list(group_type="batch")

for entry in rate_limits:
    models = f" ({', '.join(entry.models)})" if entry.models else ""
    print(f"{entry.group.type}{models}")
    for limit in entry.limits:
        print(f"  {limit.type}: {limit.value}")
```

The `if entry.models` guard skips the model names when an entry has none, and the outer loop fetches further pages on its own.

*Step 2.* Change the filter to `model_group`, then `web_search`. Each run is restricted to that one category.

*Step 3.* Try `token_count`, `files`, and `skills`. Nothing prints, and nothing fails. All three values are valid, yet `data` is always empty, since limits for the Token Counting API, the Files API, and the Skills API aren't returned by either list endpoint. The workspace endpoint accepts the same six values.

*Step 4.* On paper, describe the paging that a raw HTTP client would do. Without the optional `limit` parameter, one response carries every remaining entry and `next_page` is `null`. With `limit` set anywhere from 1 to 1,000, a truncated list comes with a cursor in `next_page`. The client sends that cursor as `page`, repeats the same `group_type` filter, and continues until `next_page` is `null`.